**Decision guide: proposing an MCP Working Group or an Interest Group**

Someone who wants to organize work around the Model Context Protocol (MCP) has two group types to choose from. A Working Group (WG) produces SEPs (Specification Enhancement Proposals), implementations and code. An Interest Group (IG) shares knowledge, identifies problems and gathers requirements. SEP-2149 (Final, created 2025-01-15, preserved as accepted without later changes) sets different entry routes and reporting loads for them.

| | Working Group | Interest Group |
| - | - | - |
| Starting point | A widely acknowledged concern that requires coordination | The creation template in `#wg-ig-group-creation` on the MCP Discord |
| Approval | Creation PR into `docs/community/<name>/overview.mdx` approved by Maintainers; charter PR into `docs/community/<name>/charter.mdx` approved by a single Core Maintainer | Review by a Core Maintainer; sponsorship of the IG and its Facilitator(s) by at least two Core Maintainers or one Lead Maintainer |
| Further step | The WG Lead approves the initial member list | Once sponsored, the Facilitator(s) organize the IG and create a charter |
| Reporting | Quarterly updates | No formal requirement |

CODEOWNERS gates both WG pull requests, and the Core Maintainer who approves the charter should notify all Core Maintainers.

**A WG fits** when the goal is concrete deliverables and the group can report at the end of January, April, July and October. Each update covers progress against deliverables, blocked items and escalations, membership changes, upcoming priorities and resource needs. It is posted as a document in the WG's GitHub Discussions category, and discussing it in a core maintainer meeting is optional.

**An IG fits** when the goal is discussion and requirements gathering. It owes no quarterly update, although it should keep its charter and member list current.